A skipped call's `tool_result`, in the beta browser toolset of the Anthropic Python and TypeScript SDKs, is the answer to a call that was left unrun because an earlier call in the turn failed. Three things are required in it: `is_error`, the `toolset_name` taken from the call, and fixed wording that must match exactly. The SDK's tool runner sends an identical answer, so a manual loop mirrors it.

```typescript
results.push({
  type: "tool_result",
  tool_use_id: call.id,
  toolset_name: call.toolset_name,
  content: "Not executed: an earlier action in this turn failed.",
  is_error: true
});
```